`envHelper` is a string setting on a `stdio` (local command) entry in `managedMcpServers`, the key that lists managed MCP servers for Claude Desktop on 3P. It names a script that prints environment variables to stdout as a JSON object. The script runs when the local server starts, its result is cached for `envHelperTtlSec`, and its values take priority over `env`. When a bootstrap server delivers `envHelper`, the user must approve it first, unless machine-scoped device management set that server's address; `trustBootstrapDelivery` overrides that default. Values from an MDM profile, the local configuration file or the Enterprise Admin Console need no approval.

```json
{
  "name": "tickets",
  "transport": "stdio",
  "command": "/usr/local/bin/tickets-mcp",
  "envHelper": "/usr/local/bin/tickets-env.sh"
}
```